**Q: Is there an admin setting in Claude Desktop for SSH hosts where the sandbox fails to start?**

Yes. Claude Desktop v6.28899.2, released 2026-11-19, added the managed configuration key `sshHostSandboxUnavailable`, which sets what happens when the sandbox cannot start on an SSH host. It shipped as Beta, and it is an enum with two values, `warn` and `refuse`. With MDM (plist or registry deployment), use that key name. In JSON, for example for non-MDM users or Bootstrap, it goes under `codeSurface`:

```json
{
  "codeSurface": {
    "sshHostSandboxUnavailable": "<warn|refuse>"
  }
}
```

Replace the placeholder with one of the two values. The release notes told administrators to update all devices before putting the key in a device profile, since older Linux and Windows versions can reject such a profile.